**Q: When the srt proxy decrypts TLS, which hostname goes on the certificate it shows the client?**

Under `network.tlsTerminate`, Anthropic Sandbox Runtime (srt) normally mints the leaf certificate for the server name read from the client's ClientHello. It uses the CONNECT target instead in three cases: when the ClientHello has no server name, when that name cannot be read as a plain DNS name, and always when `requireHostMatch` is set. A plain DNS name means letters, digits and inner hyphens in dot-separated labels, with no trailing dot, so a name containing an underscore does not qualify. With `requireHostMatch`, requests are answered `421` if the server name does not match or is not a plain DNS name.